Mei pays for a Claude subscription and runs security scans with it in Claude Code. As her team's DevOps engineer, she plans to reuse that login for automated pull request scans on a build machine in the office.

Neither part of the plan works with the Claude Security plugin's GitHub Actions job. A paid plan can't sign the job in. It needs Anthropic API access or a third-party provider, such as Amazon Bedrock, Google Cloud's Agent Platform, or Microsoft Foundry. It also needs a GitHub-hosted Linux runner on GitHub.com.

Mei follows the plugin's [GitHub Actions guide](https://github.com/anthropics/claude-plugins-official/blob/main/plugins/claude-security/CI.md) in the `anthropics/claude-plugins-official` repository, which covers adding the workflow and creating a credential for this job alone. The scans count toward the account owning that credential. She enables the job only where she trusts everyone who can push.